**Creating a per-account `wag` credential with the CLI**

Per-account `wag` credentials handle two accounts, such as `acme-prod` and `acme-sandbox`, that share one MCP server URL. With workload authorization grants (beta) in Claude Managed Agents, each account gets its own credential in its own vault, with `aud_tenant` set to that account's identifier. This `ant` CLI command creates the production one:

```bash
ant beta:vaults:credentials create \
  --vault-id vlt_011CZkZDLs7fYzm1hXNPeRjv \
  --display-name Tickets \
  --auth '{type: wag, mcp_server_url: "https://mcp.example.com/mcp", aud_tenant: "acme-prod"}'
```

Repeat it with a second vault for `acme-sandbox`. A session uses one credential per server URL, so reference only the vault for the account you want.